**Q: Okay, dependencies installed and documents fetched for the knowledge-wiki quickstart. How do I actually start it, and should I read anything before I start running cells?**

Open the notebook in JupyterLab:

```bash
jupyter lab distill_documents_into_knowledge_wiki.ipynb
```

The quickstart's setup file, skill.md, in anthropics/claude-quickstarts has Claude recommend reading the "How it works" part of `README.md` before running any cells. The reason is that the pipeline has a few non-obvious steps: the schema that is seeded into the memory store, the single message that states the goal and names the agents, the checks on what ran, and the read-only analyst attach. The README describes the notebook as a tutorial to run top to bottom once on the worked example, then point at your own corpus.